Three simultaneous reviewers do not need three roster slots in Claude Managed Agents (beta). A coordinator, the agent that delegates inside a multiagent session, may spawn several copies of any agent it has listed, so one reviewer entry covers them all. Each copy runs in a child thread, and a session allows at most 25 of those, counting idle ones. Slots are for distinct agents, and `subagents.predefined_agents` holds up to 20 unique ones.